**Is the first row of List projects our most recent project?**

*I grabbed it for a "latest project" tile and got something ancient.*

You got the oldest one. The Compliance API for Claude Enterprise sorts projects by creation date ascending, so the newest project is at the end of the results.

Attachments follow a similar rule: List project attachments sorts by `created_at` ascending and breaks ties by `id`. Projects in the new projects experience, in which Claude runs the work in remote sessions, are the exception. Their attachments are sorted by file path, so an entry's position in that list doesn't tell you when it was added.